**Which `axt-verify` options deal with archived checkpoints? I can never keep them straight.**

Three flags cover it for the Access Transparency transparency log (beta), where a checkpoint is the signed statement committing to all entries so far:

| Flag | Purpose |
|---|---|
| `--save FILE` | Writes the checkpoint the run verified, verbatim. |
| `--from FILE` | On a later run, makes the log prove it still extends that checkpoint. |
| `--from-trusted` | Replaces `--from` when the key that signed the archive has since rotated out. |

A `--from` file must verify under the ECDSA key built into your release, otherwise the exit status is `1`. With either `--from` or `--from-trusted`, a file whose origin is not your organization's also fails.